**`BetaHeartbeatPreconditionFailedErrorDetails`**

`BetaHeartbeatPreconditionFailedErrorDetails` is the Claude API object that describes a refused heartbeat on an environment work item, in the beta Environments reference. It has two fields:

```
current_state: BetaWorkLeaseState
error_code: "heartbeat_precondition_failed"
```

`current_state` shows the work item's lease as the server holds it. Inside it, the boolean `lease_extended` is always false, since a refused heartbeat does not extend the lease.